**Permissions and model choice when a Claude Code subagent resumes**

Running `/model` in a Claude Code session stopped affecting one group of agents as of version 2.1.327, dated November 17, 2026: those launched with no model specified kept their starting model when resumed. Permission prompts, or refusals in sessions where no one can answer, also became possible for an agent woken by a sibling's message, since it now followed the session's permission settings. Both changes concern resumed subagents.